**The `MCPClient` class**

`MCPClient` is the class in the TypeScript Model Context Protocol (MCP) client tutorial that holds the connection, the tools and the conversation. The connection consists of an MCP `Client` and a `StdioClientTransport`. Tools are stored as `Anthropic.Tool[]`. The `messages` array keeps the conversation, which lets Claude answer follow-up questions. Its fields are:

```typescript
class MCPClient {
  private mcp: Client;
  private _anthropic: Anthropic | null = null;
  private transport: StdioClientTransport | null = null;
  private tools: Anthropic.Tool[] = [];
  private messages: Anthropic.MessageParam[] = [];
  // constructor and methods follow
}
```